**Give me a pre-upgrade checklist for leaving Claude Fable 5.1. What can break on the 5.2 models?**

The November 9, 2026 release notes listed four changes that could break code on Claude Fable 5.2 and Claude Mythos 5.2:

1. With `prefix_mismatch_behavior` unset, a request failing the prefix check got a 400 error on every account. Check whether your code changes `system`, `tools`, or earlier messages.
2. No other model read their thinking blocks, so the API dropped those blocks on a model switch, with no error.
3. The earlier `computer_20251124` tool returned a 400 error everywhere except Amazon Bedrock. Move to the computer use toolset.
4. As advisor tool executors, they accepted only Claude Fable 5.2 or Claude Mythos 5.2 as the advisor. Any other advisor returned a 400 error.